`$message->content`, on a message returned by `$client->messages->create` in the Anthropic PHP SDK, is an array of polymorphic blocks, meaning its elements can be of different classes: `TextBlock`, `ToolUseBlock` or `ThinkingBlock`. Reading `->text` from `content[0]` without a type check throws whenever the first block is not a `TextBlock`. One such case is extended thinking being enabled, with a `ThinkingBlock` in first position.

```php
echo $message->content[0]->text; // throws if the first block is not a TextBlock
```